**I'm mapping Anthropic Workspaces into our internal inventory. What fields can I expect on each one when I list them?**

The example response for the Claude API's List Workspaces endpoint (`GET /v1/organizations/workspaces`) shows this Workspace object inside the `data` array:

```json
{
  "id": "wrkspc_01AbCdEfGhJkLmNpQrStUvWx",
  "archived_at": "2024-11-01T23:59:27.427722Z",
  "compartment_id": "f8a7b6c5-4d3e-4f1a-8b9c-0d1e2f3a4b5c",
  "created_at": "2024-10-30T23:58:27.427722Z",
  "data_residency": {
    "allowed_inference_geos": "unrestricted",
    "default_inference_geo": "global",
    "workspace_geo": "us"
  },
  "display_color": "#6C5BB9",
  "external_key_id": "ekey_01SDCCSbTxrXDpWc1phhtcfK",
  "name": "Workspace Name",
  "tags": {
    "env": "prod",
    "team": "platform"
  },
  "type": "workspace",
  "user_profile_id": "uprof_01SDCCSbTxrXDpWc1phhtcfK"
}
```

The prefixes in that example help tell identifiers apart: `id` starts with `wrkspc_`, `external_key_id` with `ekey_`, and `user_profile_id` with `uprof_`. The `data_residency` field is a nested object holding `allowed_inference_geos`, `default_inference_geo` and `workspace_geo`, and `type` has the value `"workspace"`.